Priyanka administers access for a logistics company whose staff use Claude Enterprise. Every quarter she copies the names of the company's permission groups into a spreadsheet by hand, and she wants a script that fetches the list for her.

The Claude API has an endpoint for this job, called List RBAC Groups. A `GET` request to `/v1/organizations/rbac_groups` lists the RBAC Groups in the Claude Enterprise tenant, so her script can rebuild the spreadsheet from the response.

```bash
curl https://api.anthropic.com/v1/organizations/rbac_groups \
    -H 'anthropic-version: 2026-10-21' \
    -H "Authorization: Bearer $ANTHROPIC_API_KEY"
```

One condition decides whether the approach works: the RBAC Groups API is available to Claude Enterprise organizations only. Priyanka's company qualifies, while an organization that is not on Claude Enterprise has no access to this endpoint.